**Q: Every few weeks one of us pastes nearly the same room-booking request into Claude Code, and half the time somebody forgets the bit about trying later time slots. Only the date ever changes. Is there a cleaner way? We already run our own MCP server.**

Save that request on your MCP server as a prompt, which is a stored message people pick from a menu. Prompts fit this case well: a message sent to Claude again and again with only a small part changing.

Retyping is where steps such as "if 9:00 is taken, try 10:00, then 11:00" get dropped. With a prompt, the fixed wording lives on the server. Whoever books the next meeting picks the prompt from Claude Code's list of commands and types the date, and Claude gets the whole message with the date filled in.